The Zoom Team Chat skill, `build-zoom-team-chat-app`, belongs to the partner-built Zoom plugin in the anthropics/knowledge-work-plugins GitHub repository. It lays out two quick-start paths. Path 1 covers the Team Chat API and is meant for sending messages as a user account. Path 2 covers the Chatbot API and is meant for building interactive chatbots with rich messages. The skill warns that the two integration types are not interchangeable: picking the wrong one early leaves authentication, scopes and endpoints mismatched, and the implementation fails.